**The `prompt-audit` subcommand of the `claude-api` skill**

`prompt-audit` is a subcommand of the `claude-api` skill in Claude Code. It was added in version 2.1.221, released August 4, 2026. The subcommand audits two kinds of text, prompts and tool descriptions, and what it looks for in them is patterns that were written for older models.